**How to bring Claude Sonnet 5.6 to a chat app that sits behind LiteLLM**

This procedure suits a Messages API chat product whose calls pass through LiteLLM. Steps apply to any starting model unless they name one.

1. **Change the model ID, then verify each layer.** After setting `claude-sonnet-5-6`, confirm support in the platform, the deployment, the region, the SDK, and any gateway.
2. **Prepare for waiting.** Show progress and avoid timeouts. Using LiteLLM triggers this step, and so does streaming thinking summaries or running a client that waits for text.
3. **Teach the renderer about thinking.** Thinking can't be turned off on Claude Sonnet 5.6, so handle thinking blocks in responses. If the interface shows thinking text, or the text between tool calls, set the thinking display.
4. **Cover refusals.** A refusal arrives as `stop_reason: "refusal"`, and `stop_details` can name its category. Handle all categories and configure fallback, either on the server (in beta, on supporting platforms) or in the client through SDK middleware or your own retry.
5. **Measure tokens.** Take a few whole requests and compare their token usage. A team leaving Claude Sonnet 4.6, Claude Sonnet 4.5, Claude Sonnet 4, or Claude Haiku 4.5 should budget for more text and image tokens, update any code that rescales image coordinates, and, if it has a Priority Tier commitment, plan capacity without that tier.
6. **Pick an effort level.** Try several values of `output_config.effort` on real tasks, set one, and record its cost. Then review the prompts.
7. **Rehearse.** Run the migrated app in a development environment before any production traffic moves. Every starting model ends on this step.